**Q: Our app never shows Claude's reasoning to anyone. Can I keep it out of the response without breaking follow-up turns?**

Set `display` to `"omitted"` inside the `thinking` object of your Claude Messages API request. The thinking content is then redacted, but the response still includes a signature, which preserves continuity across multiple turns. The other value, `"summarized"`, returns thinking normally. The field is optional and exists on two thinking types, `enabled` and `adaptive`:

```json
{"thinking": {"type": "adaptive", "display": "omitted"}}
```

If you leave `display` unset, the default differs by model, so state it explicitly when your code relies on one behavior.